# Questions and answers: which Anthropic C# SDK version added it?

**When did `claude-opus-5-6` and `claude-sonnet-5-6` appear in the SDK?**
Both came in 13.24.0, dated 2026-12-21. Thinking titles (beta) and the stop reason `schema_enforcement_failed` were part of that release, and 13.25.0 added `schema_enforcement_failed` to the beta `stop_details` types a day later, on 2026-12-22.

**Can a C# program delete an Admin API key?**
The delete endpoint was added in 13.21.0 (2026-12-14) and removed in 13.24.0. Version 13.21.0 also brought listing, reading and updating of Admin API keys, the `key_type` field, and type and principal filters for the API key list.

**Which version knows the zero data retention value for a Workspace?**
It is 13.23.0 (2026-12-18), where `none` was added to `safeguards_storage`.

**What changed for Amazon Bedrock?**
Version 13.22.0 (2026-12-16) added caller types for an IAM user and for a root user.

**Do traces show what kind of refusal occurred?**
The client's OpenTelemetry spans gained the refusal category in 13.21.0.

**Which API error codes are new across these releases?**
Five are worth matching. Two concern MCP (Model Context Protocol) servers: `mcp_server_name_invalid` from 13.21.0 and `organization_mcp_servers_disabled` from 13.23.0. Version 13.23.0 also added `organization_media_urls_disabled` and `schema_compilation_rate_limit_exceeded`. The fifth, `cmek_not_approved`, was added to message creation in 13.24.0.